Arjun operates a platform that runs agents for other teams and manages the model provider on their behalf. He wants to supply model prices from his own host application. The Claude Agent SDK for TypeScript added this in version 0.3.246: `modelPricing` support in the `managedSettings` option. It applies to hosts that set `CLAUDE_CODE_PROVIDER_MANAGED_BY_HOST`, so Arjun sets that variable and places `modelPricing` inside `managedSettings`. There is one exception to plan for. An admin-managed settings source that sets `modelPricing` still wins over the value the host passes. When one team's prices do not match what Arjun supplied, he checks whether that team's administrator has set `modelPricing` in an admin-managed settings source.